After a week of trial team practice, a student realizes he has not touched his study cards and wonders whether the tool will nag him or force a catch-up schedule. The flashcards skill (`/law-student:flashcards`) in the law-student plugin of Anthropic's claude-for-legal repository does neither. Enforcing study discipline is on its list of things it does not do.

The skill is direct about the cost: missed review days compound. Each card has a next review date, and cards whose date has passed remain due. All the skill does is show what is due, for example in the due-today count from `--stats` or at the front of a `--drill` session. Whether to drill is his decision.